Fine-tuning a vendor's AI system on in-house data, giving it a different intended purpose or rebranding it can shift an organization's EU AI Act role: what began as deployment may make it a provider of the modified system. Any change that goes beyond configuration is meant to prompt Claude to raise this possibility, marked for checking against current AI Act text at Article 25, on provider obligations and substantial modification. In the ai-inventory skill of Anthropic's ai-governance-legal plugin, published in the claude-for-legal repository, this warning is called the dual-role flag.